**Q: What does a complete spend setup look like in Claude Enterprise? One company-wide limit feels too blunt.**

An organization ceiling is only one layer. Claude Academy's example company, Pluto, combines five controls:

- An organization ceiling
- Group caps sized to typical usage
- A mid-range default model
- A monthly review of spend caps and requests
- Per-member overrides for the handful of Platform engineers running well above their group

Timing matters for the last item, because Pluto adds those overrides after the first usage review. The aim across the set is to avoid throttling adoption. Pluto wants weekly active usage in every business unit by the end of the quarter, and caps sized to typical usage keep members working instead of paused.